The Initializer Agent is the first of the two agents in the Autonomous Coding Agent Demo, part of Anthropic's claude-quickstarts repository. It runs in session 1 and performs four jobs. It reads `app_spec.txt`, the application specification, and creates `feature_list.json` containing 200 test cases. It also sets up the project structure and initializes git.